A cell leader is helping to map her area for the daily report. One box on the floor plan is labelled only "Mill", and the plant's data holds two mills. Which one gets the box? The daily-production-report skill in Claude for Manufacturing tells Claude not to pick: when a label could match two assets, it proposes neither and asks which one it is. The cell leader names the right mill, and that match becomes part of the layout she confirms. This matters because the floor view, a schematic with each machine's numbers sitting where the machine is, is designed to prevent a machine being shown with another machine's OEE because a label was matched by guess or a small label was misread. For hard-to-read labels marked `unsure`, Claude likewise proposes no asset; it quotes what it read with a question mark and asks for a correction.